Two engineers at an events agency have different jobs. Ingrid is building a new Node.js server that must authenticate with Zoom, receive its events and call its API, and she wants to write as little connecting code as possible. Owen has a working backend that only needs to make a few calls to Zoom.

The `rivet-sdk` skill in the partner-built Zoom plugin for Claude sends them down separate paths. It tells Claude to use Zoom Rivet, a Node.js framework for Zoom integrations, when the user wants a Node.js server that combines Zoom auth, webhooks and API calls with minimal glue code. That is Ingrid's case. If the user only needs direct API calls from an existing backend, as Owen does, the skill tells Claude to chain with the plugin's `rest-api` skill. The skill describes Rivet as recommended but not mandatory.